**Q: Which claude-tag-oncall skill deals with noisy alert channels and escalated support tickets?**

Both fall to `incident-investigate`, the same claude-tag-oncall skill that investigates incidents. For the alert feed itself, you can ask "@Claude which of these alerts matter?", "@Claude did we miss anything overnight?" or "@Claude is this channel too noisy?". The review can also be scheduled with "each weekday morning, list alerts nobody replied to". For customer-problem reports, the plugin's README gives examples such as "@Claude support escalated this ticket <link> — what went wrong?" and "@Claude customer X can't check out, can you take a look?".